Researchers at a consultancy kept running searches in a browser and pasting the results into Claude Desktop, because Claude in their self-hosted setup had no search tool to look things up with. Their administrator wanted to end the copying.

The fit was the managed `websearch` built-in tool, which Claude Desktop v1.15962.0 (2026-06-25) added for third-party (3P) deployments so that self-hosted deployments could search the web. An admin set it up in managed config, the settings that administrators provision for the app, by configuring a search service: Brave, Tavily, Exa, or a custom endpoint.

Once configured, the tool was available in both the Cowork and Code tabs. The administrator chose Tavily in managed config, and that served the researchers working in Cowork as well as the two developers working in Code.